The report directory of the Claude Security plugin for Claude Code, `CLAUDE-SECURITY-<timestamp>/`, holds only what the user reads, because the run's working files are removed once the report is written. The directory carries its own `.gitignore`, so a stray `git add` never sweeps a report or a suggested patch into a commit. The report stays searchable where it sits. A user who wants it in history deletes that one `.gitignore` and commits the report like any other file.